**Declaring the OAuth Client Credentials extension in an MCP client**

`io.modelcontextprotocol/clientCapabilities` is the key under a JSON-RPC request's `params._meta` where a Model Context Protocol (MCP) client lists its per-request capabilities. A client that uses the OAuth Client Credentials extension must include the extension's identifier there, under `extensions`, with an empty object as the value:

```jsonc
{
  "jsonrpc": "2.0",
  "id": 1,
  "method": "...",
  "params": {
    // Other fields...
    "_meta": {
      // Other fields...
      "io.modelcontextprotocol/clientCapabilities": {
        "extensions": {
          "io.modelcontextprotocol/oauth-client-credentials": {},
        },
      },
    },
  },
}
```